**Q: What's an "advisor" in Claude Managed Agents?**

An advisor is a model that the session's primary thread may consult mid-turn. In the beta Sessions API it appears as `BetaManagedAgentsAdvisor`, a platform advisor roster entry with two fields: `type`, which is `"advisor"`, and `model`, a string holding the advisor model id.

```json
{ "type": "advisor", "model": "<advisor model id>" }
```

On a session with a coordinator topology, an advisor can show up in the `agents` array of `BetaManagedAgentsSessionMultiagentCoordinator`, next to `BetaManagedAgentsSessionThreadAgent` entries. When you configure a multiagent roster, the matching entry type is `BetaManagedAgentsAdvisorParams`.